The **Claude Code Review** check run, found in a GitHub pull request's **Checks** tab, lists the findings of Claude's managed Code Review service in one table sorted by severity. Its columns are Severity, File:Line and Issue. It also includes any finding whose inline comment GitHub rejected. An example row:

| Severity | File:Line | Issue |
| - | - | - |
| 🟡 Nit | `src/auth/session.ts:88` | `parseExpiry` silently returns 0 on malformed input |